Tool acceptance rate, as derived from Claude Code Analytics API data, is calculated for each tool type as `accepted / (accepted + rejected)`. The inputs are the counts of tool proposals that the user accepted or rejected, found under `tool_actions` in each record. Take this edit tool entry:

```json
"edit_tool": {
  "accepted": 45,
  "rejected": 5
}
```

Here the rate is 45 / (45 + 5), which is 90 percent.